To fill the wait while Claude Opus 5.6 reasons about a floor plan, the developer of an office seating planner rotates canned messages such as "Crunching numbers" on a timer. Customers have noticed that the messages have nothing to do with their request.

Thinking titles give the interface something real to show. They are short titles that say what the model is working on, and Claude Opus 5.6 can stream them when the thinking display setting is:

```text
display: "titles"
```

The planner can put each title in its status line as it arrives and retire the timer. Titles take the place of the thinking summary, so a panel that showed the text from `display: "summarized"` should show titles instead. The feature is in beta on Claude 4 and later models.